**Q: Zoom Video SDK, Windows. Which jobs go to which rendering path?**

The decision guide in the Zoom plugin for Claude (partner-built, in Anthropic's knowledge-work-plugins repository) sorts seven use cases between the two paths.

The Canvas API, where the SDK renders video into your window, is recommended for a standard video conferencing UI, a video grid or gallery layout, and simple video display.

For the remaining four, the guide recommends the Raw Data Pipe, where your code receives YUV420 frames and renders them itself: custom video effects or filters, AI/ML video processing, a custom recording format, and video compositing.

A gallery of participants therefore goes to the Canvas API, while a feature that applies a filter to the picture goes to the Raw Data Pipe.